Each `agent.message` event on a Claude Managed Agents (beta) session stream holds a reply from the agent. The reply sits in `event.content` as blocks, and the ones with `type` equal to `"text"` expose their words through `block.text`. In the Python SDK, with `stream` opened by `client.beta.sessions.events.stream(session_id)`, the handler is short:

```python
for event in stream:
    if event.type == "agent.message":
        for block in event.content:
            if block.type == "text":
                print(block.text)
```